At a youth mentoring nonprofit, the deputy director handles both hiring and grants, and this month brings an open role, a vacant board seat and a report due to a funder. The Claude for Nonprofits plugin, pre-installed for every verified nonprofit, has skills for each. Its "your team" skills cover job posts and interview guides, new-hire onboarding, HR policy answers and board recruitment, so the open role and the board seat both fall in that area. Its fundraising skills cover funder and grant research, proposal writing, grant reporting, and donor and funder relations. The funder report belongs there. Proposals are drafted from the organization's own material, and staff questions are answered from its own handbook.